An analyst named Ife reopens an old chat and finds it running on the company's default Sonnet model, although she started it on an Opus model. Her administrator had just removed every Opus entry from Claude Desktop on third-party (3P).

In Claude Desktop 20.10192.0 or later, when a chat's model leaves the `inferenceModels` list, the app normally looks for a model of the same family at the same version or newer. If no model replaces the one that left, the work continues on the default model, which is the first entry in the list. It does so wherever that default model runs. A chat that was on `eu.anthropic.claude-opus-5` can therefore continue on `us.anthropic.claude-sonnet-5` if that ID comes first, and a move to a different gateway route is possible too. An administrator who wants to avoid this should list only IDs for one region, including the first entry.